**Reference card: three fallback credit errors that dropping the token resolves**

Fallback credit (Claude Platform, beta header `fallback-credit-2026-07-01`) attaches a credit token to some refusals, and a retry on another model can redeem it. For the three errors below, resending the request with no token is a valid fix. Each is a 400 `invalid_request_error` whose message starts with `fallback_credit_token:`.

| Rest of the message | Trigger | Can the token stay? |
|---|---|---|
| `has already been redeemed; retry without it` | A token from a message thread was used a second time | No |
| `cannot be redeemed from a sandbox with restricted network access; retry without it` | Code inside a sandbox with limited networking sent the retry | No |
| `invalid or malformed` | The token was altered or cut short | Yes, if it's sent exactly as received |

**Already redeemed.** Tokens that come from a message thread are good for a single redemption. Once one has been spent, later attempts should omit it.

**Restricted sandbox.** The rejection depends on where the calling code runs. The instruction in the message is the remedy: send the request again and leave the token out.

**Malformed.** This row is the only one with two ways forward. If the original value from the refusal is still available, pass it back character for character. If only the damaged copy remains, proceed without a token.

The first two messages spell out their own fix by ending in `retry without it`. The third doesn't, so a handler that searches for that phrase needs a separate branch for `invalid or malformed`.